**tres-data-collection-commit v1: exit after triggering**

Version 1 of tres-data-collection-commit, a skill in the TRES Finance plugin, starts a Commit (the job that collects on-chain data for onboarded wallets) and then exits without waiting for the job to finish. The behavior is intentional. The skill's own explanation is that "full-data commits can take a long time, and polling synchronously inside chat is painful at the long end." Waiting for completion is described only as a future enhancement that v1 does not implement.